**Clusters that support `fqdnGke`**

The `fqdnGke` value of `egress.mode`, which limits sandboxes to port 443 on listed hosts, works in one place: Google Kubernetes Engine (GKE) with Dataplane V2. It belongs to `cma-sandboxes`, Anthropic's Helm chart for one Claude Managed Agents (beta) sandbox per session. Amazon EKS, other clusters, and GKE clusters lacking Dataplane V2 have only the default mode. That mode allows the public IPv4 internet and blocks private ranges, the cloud metadata server, and the addresses in `egress.clusterCIDRs`.